**Speeding up a literature review for genomic findings**

Reading papers, pulling out experimental details and tracking down overlooked citations can occupy a scientist for several days. The same review can take place in conversation, with a reference link for every article mentioned and pointers to particular sections worth reading independently. The condition for this is connecting Claude to PubMed, which gives it access to the actual papers and brings real-time literature integration into a genomic analysis.